Cloud Audit Logs is the Google Cloud facility that records API activity for Claude Models on Google Cloud (Anthropic managed), the Claude API run by Anthropic and reached through your Google Cloud project. The records live in your project, and the entries are listed under the `claude.googleapis.com` service. Their scope has a limit: an entry exists only for a request that passes through `claude.googleapis.com`.